One hundred messages is the default limit when the Slack plugin's `summarize-channel` command reads a channel's recent messages. The command, part of the partner-built Slack plugin in Anthropic's anthropics/knowledge-work-plugins repository, directs Claude to locate the channel ID first and then fetch recent messages as material for the summary. The tool named for this read, with its default limit of 100 messages, is `slack_read_channel`.